**Runbook: investigating a surprising score in a Claude API eval**

Use these steps when an eval result is much better or worse than expected, or when it disagrees with what you see in production. The aim is to learn whether the number reflects the model or a flaw in the eval.

**Step 1: Read the saved trajectories.** A trajectory is the stored record of one trial of one case. These records let you attribute the score to the model or to an eval bug without running the case again. In the eval report, the full viewer renders them in its Transcripts tab, while the lite version links to them from the per-case rows.

**Step 2: Check that the comparison is valid.** If the surprise is a shift from an earlier score, find out whether the grader changed in between. Scores from either side of a grader change cannot be compared, which is the reason to version the case set and the grader together. Confirm too that dependencies are pinned and the environment is specified, since reproducibility over time depends on both.

**Step 3: Confirm which model answered.** Look at the `model` value in the responses, because a silent substitution may show up nowhere else. Scores from a model other than the requested one measure nothing. If the provider exposes usage or billing records, compare the eval's aggregate with them once.

**Step 4: Diff the eval against production.** Go through each of these and compare it with what actually ships:

- scaffolding
- sampling parameters
- model version
- tool definitions
- system prompt

A difference in any of them means that the eval's configuration does not match production.